An angel investor, Henrik, is reviewing a small logistics startup he backed and wants a plain test for whether it has moved past the period right after going to market. Anthropic's Founder's Playbook, its guide to building an AI-native startup, calls that period the Launch stage and defines an exit condition with three elements.

First, growth is repeatable and channel-driven, meaning users arrive predictably through specific channels. Second, the product can handle production workloads, with reliability that holds under real conditions. Third, operations run without founder bottlenecks, so the founder is no longer personally handling support, triage, sprint planning or reporting.

Henrik can turn these into three questions for the founder: whether new customers come in predictably, whether the product stands up to real use, and whether routine work proceeds without her. The guide presents all three as parts of a single exit condition.